**I blocked new sign-ins and revoked the sessions on our Claude Tag AWS role. How do I confirm that Claude didn't get back in?**

Check AWS CloudTrail, allowing a few minutes for it to record new events. Look in the US East (N. Virginia) region or in a multi-region trail for an `AssumeRoleWithWebIdentity` event on the role. That is the action Claude Tag uses to sign in with its identity token. What matters is an event that succeeded after the time you revoked the sessions.

If you find one, check that new sign-ins were really stopped, either by a trust policy that no longer accepts Claude's tokens or by removing the connection from the **Cloud roles** table. Then use **Revoke active sessions** on the role in IAM again.